AppTweak API, the plugin that AppTweak makes for Claude, shows two items under "What's included" on its Claude marketplace listing. The first is the AppTweak API MCP, which connects to app.apptweak.com. The second is a component named apptweak-api-guidance, which explains AppTweak's two AI plugins. The plugin as a whole is for exploring the AppTweak API documentation and executing API requests from a coding agent.